Location and network policy are two separate questions when defining an environment (a container template) in Claude Managed Agents (beta). Whether tools execute in Anthropic's infrastructure or in yours is answered with `"cloud"` or `"self_hosted"`, and that answer goes in `config.type`. How outbound traffic is treated is answered with a policy value like `"limited"`, one level deeper, in `config.networking.type`. The second question has no effect for `self_hosted`, where you control egress yourself.